The `playground` skill in Anthropic's claude-plugins-official repository specifies how its interactive HTML playgrounds look: a dark theme with minimal chrome, a system font for the UI, and monospace for code and values. It also treats too many controls at once as a common mistake. The remedy it gives is to group controls by concern and to hide the advanced ones in a collapsible section.